**Is adaptive thinking opt-in on the Messages API?**

*I assumed Claude never thinks unless I enable it, and that I can always disable it. True?*

Neither assumption holds everywhere. In the Messages API, adaptive thinking (Claude choosing per request whether and how long to reason) is on by default. You can turn it off with this setting, but only on models that accept the value:

```json
{"thinking": {"type": "disabled"}}
```

Some models have thinking off by default. For those, switch it on explicitly:

```json
{"thinking": {"type": "adaptive"}}
```

If you want one request shape across models, send `{"type": "adaptive"}`. It works on models that think by default and on those that think only when asked.